A systems administrator at a publishing house wants to allow exactly one Claude Tag agent through the gateway. To do that he needs the agent's full identifier, and he doesn't have it written down anywhere.

The anthropics/claude-tag-wif-gateway-sample gateway gives it to him through its log. It records every authorization decision as one JSON line containing the verified subject, the token claim that identifies one agent. After the agent's first request, he can read the full subject there. The token itself is never logged; the logging code is `gateway/access_log.py`.

One condition applies before he copies anything into his config: the subject must start with his organization's Subject prefix, which the **Connect a gateway** dialog in Claude Tag admin settings shows in this form:

```
wimse://identity.anthropic.com/org/<YOUR_ORG_ID>/agent/
```

A logged subject that starts differently should stay out of the config.